A developer at an insurance brokerage has just set up a second model to grade the concerns that Claude extracts from renewal notes. Before using it, he wants a quick sign that its grades make sense.

He can test this LLM judge once on eval cases that code can also grade, and see whether the two graders agree. Notes that raise no concern suit this, because their expected answer is `null`, JSON's empty value, and code checks that with an exact match. Claude Academy's Meridian example eval did this with its missing-risk cases, reports with no risk section. Agreement here has a limit: code could check those answers anyway. The judge's real job is grading free text, where code can't help. Before giving it that job, he should grade a handful of saved answers by hand and compare his grades with its verdicts.